Edited history that might pass without an error on Claude Opus 5.5 or Claude Sonnet 5.5 can fail once the conversation continues on Claude Opus 5.6, because older thinking blocks carried over from those models are examined too. Blocks from Claude Sonnet 5.6 get the same treatment, although that model already requires append-only conversations; its earlier turns need to stay intact through the switch. The mechanism is the Claude API's prefix check, which confirms that nothing in the system prompt, tools or messages before a returned thinking block has changed.